Two company cards are in use at a small dental supply distributor, and the bookkeeper needs a summary from Claude that shows which card paid for which purchase. She wonders how the cards will be told apart. Under Anthropic's small-business plugin, they are identified by their last four digits. The plugin's shared personal-data file, small-business/shared/personal-data.md, says that full card numbers, CVVs and expiry dates are never reproduced in any output, whether that is chat, a spreadsheet, a CRM note or a draft email. It gives the reason in one sentence: "The last four digits identify a card; nothing more is ever needed." Her summary can label each purchase by four digits, and it carries no full number, CVV or expiry date.